With half a bag of rice, some canned beans and wilting greens, a mother has no idea what healthy dinner they add up to. Mid-Ohio Food Collective's Director of Research and Nutrition built a feature for that question: someone photographs what is in their refrigerator and pantry and gets back healthy recipes they can make tonight with what they already have. She works outside engineering. According to Anthropic's case study of the Food Collective, staff in such roles prototype with Claude on their own and hand working ideas to the engineering team to ship. In this case the engineers received a working prototype from her and took it to production in days.